**We're an agency deploying the same Claude agent files into three client organizations. How should we handle `ant apply` state?**

Keep one lockfile per organization or workspace. A lockfile records the ID of each resource that `ant apply` created, along with the organization and workspace those resources live in. The command refuses a lockfile whose organization or workspace doesn't match the credentials in use, so a single file can't serve all three clients.

By default, `ant apply` finds its lockfile by searching upward from the current directory. To bypass that search and choose a specific file, pass `--lock-file <path>`:

```bash
ant apply --lock-file locks/client-a.json .
```

Run each apply with credentials for the matching organization and workspace, and commit every lockfile after it changes.